**What does a Claude Managed Agents deployment need in its create request? I've built sessions by hand before.**

Much of it will look familiar. A deployment in the Managed Agents beta fires sessions on a schedule, and its creation body requires `agent` and `environment_id`. The `agent` field takes the same shapes as on CreateSession: a string ID, a `type: "agent"` object or a `type: "agent_with_overrides"` object. The body also takes `name`, `async_tools`, `initial_events` and `schedule`.

```json
{
  "name": "Weekly repo review",
  "agent": "agent_abc123",
  "environment_id": "env_abc123",
  "async_tools": { "type": "enabled" },
  "initial_events": [
    { "type": "user.message", "content": [{ "type": "text", "text": "Review the auth module." }] }
  ],
  "schedule": { "type": "cron", "expression": "0 20 * * 5", "timezone": "America/New_York" }
}
```

In Python and TypeScript the method is `client.beta.deployments.create`.